**I figured I'd have to copy every page of batches into a `List` before using Java Streams on them. Is there a shorter route in Anthropic's SDK?**

No copying is required. In the Anthropic Java SDK, the auto-pager (the object that `autoPager()` returns, which fetches more pages automatically as needed) has a `.stream()` method on the synchronous client. Call it and you have a Java Stream over the items of all pages:

```java
import com.anthropic.models.messages.batches.BatchListPage;

BatchListPage page = client.messages().batches().list();

page.autoPager()
    .stream()
    .limit(50)
    .forEach(batch -> IO.println(batch));
```

Here `limit(50)` caps the pipeline, so it prints at most 50 message batches. Before JDK 25, use `System.out.println` in place of `IO.println`.